An oral-history project has transcripts from sixty interviews with retired dockworkers, and the archivist wants one themed index that draws on all of them. The developer's script, built for Claude Haiku 4.5, processes a few interviews per request and merges the partial indexes afterward, because the whole collection wouldn't fit.

Claude Haiku 5.5 raises both limits involved:

| Limit | Claude Haiku 4.5 | Claude Haiku 5.5 |
| --- | --- | --- |
| Context window | 200k tokens | 1M tokens |
| Maximum output | 64k tokens | 128k tokens |

If the collection fits within 1M tokens, the splitting can go. Two cautions apply. Long prompts are billed at higher prices under long context pricing, so a single huge request deserves a cost check first. The transcripts also need recounting, since the same text counts as approximately 30 percent more tokens on Claude Haiku 5.5.